Between customer calls, an account executive keeps switching windows: one to review an account before a meeting, another to see where deals stand, a third to fix a record afterward. She would rather do it all in the chat she already has open.

The Salesforce in Claude plugin covers this. From inside a Claude conversation, a user can prep for meetings, check pipeline (the deals in progress), plan campaigns, manage quotes and orders, and update Salesforce, all without leaving that conversation. Her review before the call, her look at open deals and her record update each fall on that list. A colleague in marketing could use it for campaign planning. The plugin also serves builders, who can use it to configure and customize Salesforce. Which skills she gets depends on her company's Salesforce licenses.